A tripped Inference hooks circuit breaker, recorded in the Claude Compliance API as `inference_hooks_circuit_breaker_tripped`, can end in two ways. Inspection turns back on by itself once the organization's Inference hooks endpoint again returns a valid allow or deny answer to Anthropic's test request, at least 3 minutes after the trip. An administrator can also re-enable inspection. Automatic recovery is lost if an administrator saves the Inference hooks settings after the trip, even without changing anything, or generates a new signing secret. Inspection then stays off until an administrator re-enables it.